**Q: Where's the save button supposed to go in Canopy? I can't find it anywhere in the design.**

There isn't one. The Canopy build plan in Anthropic's archived riv2025-long-horizon-coding-agent-demo repository specifies automatic saving: mutations, meaning changes to data, fire API calls on their own. All data is stored in DynamoDB and reached through a Lambda API. On the frontend, React Query handles caching, optimistic updates and background refetching. The same API is used to export a JSON backup of all data and to restore from such a backup.